A public library's events assistant should announce author talks in the staff chat. Its developer has declared the chat service's tool server on the agent and is hunting for a token field next to the server's name and URL.

Authentication does not go there. In Claude Managed Agents, the agent definition declares the MCP server, and the credential goes in a vault, a separate store of credentials. A vault credential of type `mcp_oauth` names the server it is for in `mcp_server_url`, for example `'https://mcp.slack.com/mcp'`. A session gets the credential when the vault's ID is listed in `vaultIDs`. In the PHP SDK, he adds the credential with `$client->beta->vaults->credentials->create` and then attaches the vault:

```php
$session = $client->beta->sessions->create(
    agent: $agent->id,
    environmentID: $environment->id,
    asyncTools: ['type' => 'enabled'],
    vaultIDs: [$vault->id],
);
```